**From a prompt to a finished slide deck**

A five-slide presentation about renewable energy can be produced by a Claude API request, without the developer first building presentation expertise of their own. The same holds for other work that involves creating documents, analyzing data or processing files. Anthropic has already packaged specialized know-how for these tasks, and a request that enables code execution on a model supporting that tool can draw on it. These Anthropic-provided extensions to Claude's capabilities are called pre-built Agent Skills.